Someone maintaining a theater's ticketing system has three repositories and keeps looking for a setting that tells the agent which one to inspect.

Anthropic's orchestration mode example for the Claude API (Python) takes its project from the launch location. Its local, unsandboxed bash tool runs commands in `WORK_DIR`, which is normally `os.getcwd()`, so he starts the script from inside the repository he wants examined.

```python
if DOC_TEST_MODE:
    WORK_DIR = tempfile.mkdtemp(prefix="orchestration-")
    atexit.register(shutil.rmtree, WORK_DIR, ignore_errors=True)
    # a small sample.py fixture is written here
else:
    WORK_DIR = os.getcwd()
```

The other branch serves Anthropic's automated docs harness. When the `DOC_TEST_MODE` environment variable is set, bash gets a temporary directory containing only a small `sample.py`, and that directory is deleted when the process exits. He should leave the variable unset, or his ticketing code will not be the working directory.